A sales coordinator corrects an AI agent in Asana, sees the fix applied to that task, and then finds it did not carry over to the next one. This follows from a role-based restriction in shared memory, the feature that lets Asana's agents, called AI teammates, retain earlier instructions for many users. Anyone can give an agent feedback on a task. Only admins and editors, however, can commit feedback to permanent memory, undo it, or delete from that memory. For everyone else, feedback applies to the current task alone. Since the coordinator is neither admin nor editor, a lasting change would have to be committed by someone who holds one of those roles. Anthropic described this rule in its September 29, 2026 article on Asana.